**I think the approval rules for getting repo access in the MCP project are too strict. The Infrastructure Working Group runs access, so they can loosen the rules, right?**

No, that decision isn't theirs. In the Model Context Protocol (MCP) project, governance determines who can do what, and the Infrastructure Working Group carries out those decisions using standard tools and workflows. Changing approval requirements is explicitly outside its scope. So are setting governance policy and deciding who holds a role. The group also doesn't write voting rules, moderation policy or communications policy. It can build the workflow that grants access under the existing rules, but a request to alter the rules themselves is a governance matter.